Members of a coworking space chat with a desk-booking assistant, and some of them link their calendar only after the conversation has begun. The developer planned to hand the new credentials to the open conversation at that moment.

Claude Managed Agents does not support this. A session refers to MCP credentials through vault IDs, and the `vault_ids` field is create-only. The SDK does include the parameter on the session update call, which makes the plan look workable, but the API rejects it with "Not yet supported".

Vaults must be attached when the session is created. For this app, that means asking members to link the calendar before the chat opens, or creating a new session with `vault_ids` once they have. `sessions.update()` can still change `tools` and `mcp_servers` on an `idle` session, but it cannot bring a vault along.